Supplying fresh `extra_headers` when resuming a stopped reply on an Anthropic Python SDK message thread (beta) drops every earlier header, including `Authorization`. Left alone, the stopped call's arguments and credentials are reused by the resume, with `fallback_credit_token` as the exception. They can be overridden by passing new values or through `thread.update()`, though the API refuses resumes that alter most request fields. All of this describes a thread with `resumption` enabled.